"Which ports do I open?" asks the IT administrator of a public library system. A developer there plans to let an agent run overdue-notice scripts on a back-office computer and needs a machine specification.

For the `ant` worker, the process that serves a Claude Managed Agents self-hosted environment (beta), the list is short. It needs only outbound HTTPS, so no inbound port is involved. The host must run Linux or macOS, and it must have Bash at exactly `/bin/bash`. A Bash located at another path doesn't meet the requirement.

If the library picks a Mac, two cautions apply. The worker's bash tool runs the system Bash 3.2 at `/bin/bash`, even when a newer Bash was installed with Homebrew, so the scripts must work under that version. The macOS host also has to be prepared first if sessions will use memory stores.